For security, Claude Platform's web fetch tool retrieves only addresses that were seen earlier in the conversation context. A link qualifies if a user message contained it, if a client-side tool returned it, or if it came from a previous web search or web fetch result. Developers can disable or limit these origins with the tool's `url_sources` parameter. An attempt on an address that never came up, or came up solely in an excluded origin, ends with the error code `url_not_in_prior_context`.